The verify role, `anthropic-efs-${RoleDigest}-verify`, is what Anthropic uses for "Test setup" and later checks on a customer-held Enterprise Frontier Safeguards (EFS) S3 bucket; RoleDigest is the CloudFormation stack's 20-character role-name value. It writes, reads and deletes test objects and their versions under `verify/` and `safeguards-data/verify/`, and reads the bucket configuration. It may also read `manifest.json` and `manifest.checksum`, the inventory report manifests, under `inventory/` and `safeguards-data/inventory/`.

```yaml
- Sid: ProbeUnderVerifyPrefix
  Effect: Allow
  Action: ["s3:PutObject", "s3:GetObject", "s3:GetObjectVersion", "s3:DeleteObject", "s3:DeleteObjectVersion"]
```